**`CRMAgent`, `MarketingAgent` and `OrchestratorAgent`**

`CRMAgent` and `MarketingAgent` are the specialist classes in the multi-platform code example of Anthropic's article "Building multi-agent systems: When and how to use them" (January 23, 2026). Each has its own system prompt and 8-10 domain-specific tools. A third class, `OrchestratorAgent`, runs on `claude-sonnet-5-5` with a system prompt listing what CRM, Marketing and Messaging cover, and routes requests through `delegate_to_crm`, `delegate_to_marketing` and `delegate_to_messaging`.

```python
class CRMAgent:
    """Handles customer relationship management operations"""
    system_prompt = """You are a CRM specialist. You manage contacts, 
    opportunities, and account records. Always verify record ownership 
    before updates and maintain data integrity across related records."""
    tools = [
        crm_get_contacts,
        crm_create_opportunity,
        # 8-10 CRM-specific tools
    ]

class MarketingAgent:
    """Handles marketing automation operations"""
    system_prompt = """You are a marketing automation specialist. You 
    manage campaigns, lead scoring, and email sequences. Prioritize 
    data hygiene and respect contact preferences."""
    tools = [
        marketing_get_campaigns,
        marketing_create_lead,
        # 8-10 marketing-specific tools
    ]
```